A museum's audio-guide team generates long exhibit scripts with a non-streaming call to Claude. After they raise `max_tokens`, the job crashes immediately, and the error slips past a catch block that tests for `Anthropic.APIError`.

What they hit is an `AnthropicError`, which the Anthropic TypeScript SDK (`@anthropic-ai/sdk`) throws when the SDK itself fails. One example is refusing a long non-streaming request: with `max_tokens` above 21,333 and no `timeout` set, the SDK throws without sending anything.

`AnthropicError` is the parent class of `APIError`, the class for failed connections and 4xx or 5xx responses. Every `APIError` is thus an `AnthropicError`, but a plain `AnthropicError` doesn't match a check for `APIError`. The handler needs a second branch for `AnthropicError` after the `APIError` one. For this particular refusal, the recommended fix is to call `client.messages.stream()` and then `finalMessage()` to get the complete script.